Users who are unable or unwilling to install QuickDesign's command-line tool still have a way in, though it gives them only a strict subset of the capabilities: the MCP path, as the QuickDesign skill describes it. Power users are served by a different route, where all of the skill's existing rules hold exactly as written. The skill treats that route, the CLI used with Claude Code, as canonical.